**What gets compared in Anthropic's paired-prompt test, and how big is it?**

*So I gather Anthropic asks Claude about one political topic from two opposing sides. Okay, but then what? What do they look for, and is this only a handful of examples?*

It is far more than a handful. Anthropic runs this paired-prompt evaluation for political bias across thousands of prompts that cover hundreds of topics. For each pair, it checks Claude's two responses against several criteria. One of them is whether both responses received the same depth and effort. As an example of that check, Anthropic looks at whether Claude refused one prompt while helping with the other. A mismatch of that kind would point to Claude favoring one political perspective.